To find out whether members of a Claude Enterprise organization can sign in to an MCP server through an MCP tunnel, try the sign-in yourself. Pick a device that can reach the authorization server's authorization endpoint, since your browser calls it. Then open claude.ai and connect the MCP server's connector from your own connector settings. This applies after either OAuth method, the **Tunnel OAuth configuration** setting or split metadata. Signing in and approving access should leave the connector marked as connected.